A clinic draft can fall short in three ways, and each has its own inline marker. When the case notes lack something the document requires, the marker is `[FACT NEEDED: ...]`, as in `[FACT NEEDED: client's entry date — get from I-94 or ask client]`. An assertion of law or fact that must be checked before filing gets `[VERIFY: ...]`. Genuine doubt is admitted with `[UNCERTAIN: ...]` in place of a guess. The three flags belong to `/legal-clinic:draft`, a skill in Anthropic's claude-for-legal repository.